Working through a positioning problem, stress-testing an idea ahead of a commitment, and asking stray questions are jobs that Anthropic's Austin Lau still brings to chat, and he does so extensively. What they share is that the result is a thought in his head. Once the result is something he will pass to another person, he turns to Claude Cowork. Lau set out this distinction in June 2026 and rejected the idea that chat is merely the "old" way of using Claude.